**Keeping a tool running where confinement can't start**

Jonas ships a documentation-linting agent to a team with very mixed machines. On some of them the agent quits immediately because command confinement can't start. For this low-stakes tool he would accept running without confinement, as long as a warning is printed.

In the TypeScript Agent SDK, this is the `failIfUnavailable` field of `SandboxSettings`, the object given to the `sandbox` option of `query()`. It defaults to `true`, which stops the session at startup if `enabled` is `true` but the sandbox fails its startup check. Setting it to `false` falls back to unsandboxed execution with a warning on stderr:

```typescript
options: {
  sandbox: { enabled: true, failIfUnavailable: false }
}
```

With this setting, commands on the affected machines run with no sandbox at all. For an agent that must never run unsandboxed, Jonas should keep the `true` default.